**Can the museum kiosk drop its stream loop now?**

A museum's Go service drafts exhibit labels with Claude Managed Agents and has a "publish to display" function that curators must approve. Once the SDK's session tool runner (`client.Beta.Sessions.Events.NewToolRunner`) took over executing that function, the developer planned to remove all event handling.

That would leave curators with a blank screen and no way to approve anything. The runner executes allowed custom tool calls and returns results, but it neither shows the agent's messages nor sends confirmations. The service needs its own event-following function running beside it. That function prints messages and keeps the branch for paused calls: when `EvaluatedPermission` equals `anthropic.BetaManagedAgentsAgentEvaluatedPermissionAsk`, it sends an `OfUserToolConfirmation` event whose `ToolUseID` is the event's `ID` and whose `Result` is allow or deny, denying when nobody is attending. Executing the tool stays with the runner. Use the latest SDK, because older runners can run denied calls.